Lena's Python MCP server, which talks to its host over STDIO, worked fine until she added a few lines to see what it was doing. Now the server is broken, and the only change was her debugging output:

```python
print("Processing request")
```

That line is the cause. A Model Context Protocol (MCP) server that uses STDIO must never write to stdout, because anything written there corrupts the JSON-RPC messages and breaks the server. In Python, `print()` writes to stdout by default, so it should stay out of a STDIO server entirely, including quick temporary debugging calls.

Lena removes every `print()` and switches to the standard library `logging` module, which writes to stderr:

```python
import logging

logger = logging.getLogger(__name__)
logger.info("Processing request")
```